An MCP app widget, an interactive component that an MCP server renders inline in chat, covers four needs that elicitation (MCP's spec-native way of collecting simple input) does not, according to Anthropic's `build-mcp-app` skill. They are picking from a large or searchable list, a visual preview before choosing, a chart, map or diff view, and live-updating progress. For the large list, the skill gives the reason that elicitation has no scroll or search.